**Q: To use chat or audio in the Zoom Meeting SDK for Windows, I construct an `IMeetingChatController` or `IMeetingAudioController` myself with `new`, correct?**

No. Feature controllers, the objects through which an application uses a meeting feature such as chat or audio, are obtained from the meeting service. The `zoom-meeting-sdk-windows` skill in the partner-built Zoom plugin describes each controller as a singleton and retrieves it with a getter on `meetingService`, its `IMeetingService*` pointer:

```cpp
IMeetingAudioController* audioCtrl = meetingService->GetMeetingAudioController();
IMeetingChatController* chatCtrl = meetingService->GetMeetingChatController();
```

`GetMeetingAudioController()` returns the audio controller and `GetMeetingChatController()` returns the chat controller. In the skill's pattern, the object you create with `new` is your own event listener.